**So with the Grafana (self-hosted) plugin, what can I get done from my editor, and how do I ask for it?**

With the Grafana (self-hosted) plugin installed in Claude Code, you can manage dashboards, datasources, alerting rules, incidents and on-call schedules directly from your editor. You ask in natural language. That covers querying Prometheus metrics and Loki logs, creating and patching dashboards, managing contact points, and deep-linking to specific panels. One example prompt from the plugin's listing is "Search Loki logs for errors in the auth service". Write operations, such as creating a dashboard, depend on the service account having the Editor role; the Viewer role provides read access.